Priya, a freelance developer building a trip-planning app for a tour operator, is comparing coding aids. Her question is whether a location plugin for Claude is only a bundle of written guidance or whether it can also reach the real service while she works.

The Amazon Location Service plugin offers both. Its listing in the Claude plugin marketplace says that it connects to the AWS MCP server for live API access. Alongside that connection, it bundles detailed implementation guides on dynamic map rendering, text and nearby search with autocomplete, multi-stop route calculation and address input workflows. So the guides describe how to build the features, and the AWS MCP server is the plugin's path to live API access. Priya can try it on her own app by asking Claude, "Calculate a driving route between two addresses and display it on a map".